The backend of a bike-share support bot sends all outgoing traffic through an in-house HTTP wrapper that forwards only a fixed set of headers. A call meant to show where Anthropic sends the company's alerts comes back as `404`, and the developer starts hunting for a typo in the path.

The path, `/v1/organizations/webhooks`, is correct. It belongs to organization webhooks, a beta part of the Admin API on the Claude API for registering URLs that receive events about an organization. Each request under that path needs this header:

```
anthropic-beta: webhooks-2026-10-07
```

Leaving it out produces a `404` rather than a `400`, which makes a dropped header look like a missing route. The fix is to add `anthropic-beta` to the headers that the wrapper forwards. Calls made through the SDK or the CLI include the header automatically.